When a departing teammate also held the server API key for self-hosted Claude Managed Agents, two lists of scheduled deployments need attention: those created under the person's own identity and those created with the key. For the first, supply the person's subject in percent-encoded form; for the second, supply `server` as the subject. Either request needs both the `managed-agents-2026-04-01` beta and the `self-hosted-2026-12-01` beta, or all users' deployments come back. The value goes in the query parameter `created_by_ids[]`.